**`getStatelessWalletsPositions` in tres-asset-balance-validation**

`getStatelessWalletsPositions` is the TRES Finance query that the tres-asset-balance-validation skill, in the TRES Finance plugin for Claude Code, tells Claude to use when the `internalAccount` query times out on positions. It is run per wallet, platform and application. The query has to be given the `application` parameter; without it, it returns empty, so an empty result is a cue to check that `application` was provided.